`write` and `bash` are the agent tools that determine whether a Claude Managed Agents (beta) session can produce output files. Output files are those saved under `/mnt/session/outputs/`, a directory in cloud sandboxes whose contents the Files API captures for later listing and download. At least one of the two tools has to be enabled: `write` meets the requirement, and so does `bash`. With both turned off, the agent cannot create output files.